A redirect to an approval page, a one-time code returned through the browser, and a back-end exchange of the code for tokens form a sequence that developers who know OAuth will recognize. Linked billing in the Claude Platform OAuth beta follows these steps at `auth.claude.com` to tie a customer's Claude organization to a developer's app. In OAuth terms, it is the authorization code flow with PKCE.